**Q: What does a `sshHostCommands` entry look like, and can I pipe my tool's output through another command to extract the hostname?**

Pipes won't work. Claude Desktop doesn't interpret `command` as shell syntax, so variables fail too; write it as a program followed by its arguments. Desktop runs it and connects over SSH to the host it prints.

The setting is an array of objects. Each object needs `id`, `name`, and `command`, and may add `sshIdentityFile` and `startDirectory`:

```json
{
  "sshHostCommands": [
    {
      "id": "devbox",
      "name": "Dev box",
      "command": "acme-dev create"
    }
  ]
}
```

Here `acme-dev create` is a placeholder for your own tool. On Windows, begin the command with the program's full path. Desktop v3.6556.0 or later (macOS, Linux) or v4.16336.0 or later (Windows) is required, signed in with a Claude account.